**How do I show Claude a file or another app's window in Claude Duet for Mac? I assume a screenshot stays on my Mac until I hit send.**

That assumption is mistaken. To attach a picture of another app's window, click "+" and choose "Take Window Screenshot." The picture uploads when you pick the window, and Claude sees it when you send it. The upload therefore comes first, so check what the window shows before you pick it.

For files, Claude Duet for Mac gives you three routes: attach the file, drop it in, or open it with the app.